**Dash plugin for Claude: what are the tool names?**

The Dash plugin, which gives Claude access to documentation from Dash, the macOS API documentation browser, provides four tools:

- `list_installed_docsets`
- `search_documentation`
- `load_documentation_page`
- `enable_docset_fts`

Their names line up with the four abilities that the plugin's Claude marketplace listing describes. Listing the installed docsets (the documentation sets in a Dash library) matches `list_installed_docsets`, and searching across documentation and code snippets matches `search_documentation`. Loading a full documentation page corresponds to `load_documentation_page`, while enabling full-text search for a specific docset corresponds to `enable_docset_fts`.